**Removing turn 2's thinking but keeping turns 1 and 3**

A Claude Opus 5.6 conversation holds thinking from turns 1, 2, and 3. Sending only 2 and 3 passes, as does sending only 1 and 2, or none at all. Sending 1 and 3 fails: turn 3's block now follows turn 1's, not the block it followed when Claude wrote it. Only the first block sent is exempt from that requirement. The requirement is the prefix check's rule that thinking sent back must be an unbroken run.